`claude_meetings_external_guests_enabled` is an update type in the Claude Compliance API. It appears in the `updates` array of a `ClaudeOrganizationSettingsUpdated` activity from `GET /v1/compliance/activities`, and it reports that the organization changed the setting that lets Claude join meetings that include people from outside the organization. The schema object is `ClaudeMeetingsExternalGuestsEnabled`. Its `current_value` and `previous_value` are optional, and each is a boolean or null.

```json
{
  "type": "claude_meetings_external_guests_enabled",
  "current_value": false,
  "previous_value": true
}
```